Ingrid maintains software for a shipping company, built on a library that few people have heard of. She doubts that a recommendation tool working from a fixed list would have anything useful for her stack.

The `claude-automation-recommender` skill in the claude-code-setup plugin, published in Anthropic's anthropics/claude-plugins-official repository, does keep reference files, but they hold common patterns only. Its output guidelines tell Claude to go beyond those lists and use web search to find recommendations specific to the codebase's tools, frameworks and libraries. An unusual dependency like Ingrid's is meant to be looked up rather than ignored.

The guidelines also fix how the answer closes. Claude is told to end by noting that the user can request more recommendations for any specific category, so if Ingrid wants further Claude Code subagents or MCP servers (external tool integrations), she can ask for that category alone.